**Sharing fields on `claude_skill_auto_enabled`**

`shared_at`, `shared_by_user_id` and `shared_via` are optional fields on the Claude Compliance API's `claude_skill_auto_enabled` activity, and they describe a skill turned on automatically because it was shared. `shared_at` is the date-time when the skill was shared with the member or their group. `shared_by_user_id` is the member who shared it. `shared_via` is "direct" for a share with the member themselves, "group" for a share with a group they belong to, or "unspecified". Optional `skill_id`, `skill_name` and `skill_version` fields describe the skill that was turned on.